Which teams can have a Claude Managed Agents agent fan work out to many agents in phased background runs? All of them can, since the feature is switched on for every team. A team with hundreds of documents to process can therefore move on to configuring its agent's `multiagent` field and writing the system-prompt line that triggers runs. The feature in question is dynamic workflows.